**Counting platforms: five, three, two**

Claude runs on the first-party Claude API, Claude Platform on AWS (operated by Anthropic), Amazon Bedrock, Google Cloud Vertex AI and Microsoft Foundry. Sorting features by how many of these platforms carry them makes the pattern easier to remember. GA means generally available.

**Five platforms.** Messages, streaming and tool use are GA on all of them. So are PDF input, citations, search results content blocks, adaptive thinking and effort, extended thinking, 1M context windows, token counting and the client-implemented bash, text editor and memory tools. Bedrock adds a qualifier: it serves Claude Fable 5.2, Claude Mythos 5.2, Claude Opus 5.6 and Claude Sonnet 5.6 only on its `bedrock-runtime` endpoint, which has limits of its own, and token counting is unconfirmed there for Fable 5.2 and Mythos 5.2. Of the server-side tools (web search, web fetch, code execution, tool search, advisor), only tool search reaches all five platforms, and Bedrock offers none of the others. On `bedrock-runtime`, tool search works through the InvokeModel API and not through Converse.

**Three platforms.** The Files API, code execution, Agent Skills in the Messages API and programmatic tool calling are GA on the Claude API, Claude Platform on AWS and Foundry. Foundry counts only for Hosted on Anthropic deployments, since Hosted on Azure answers these requests with a 400. Bedrock and Vertex AI support none of the four.

**Two platforms.** Message Batches, the Models API and `inference_geo`, the data residency parameter, are GA on the Claude API and Claude Platform on AWS alone. The advisor tool is limited to the same pair, in beta, which makes it the least widely available server-side tool.